Some unresolved points in a feature spec have to be settled before work starts, while others can be worked out as implementation proceeds. Anthropic's product-management plugin calls the first kind blocking and the second non-blocking, and has Claude mark the difference. Every question also carries a tag naming who should answer it, chosen from engineering, design, legal, data and stakeholder. Both instructions come from the write-spec skill's guidance for the Open Questions portion of a PRD (product requirements document).